Under the Marketing and Websites categories of the Claude marketplace sits a plugin for searching ad libraries whose developer tier reads "Verified." That label means Anthropic has verified the identity of the developer behind it. The developer is Markifact, and the plugin carrying the label is Ad Library by Markifact.